**EFS bucket and key: settings added to AWS's instructions**

The EFS bucket and key are the S3 bucket and KMS key used for an end customer's Enterprise Frontier Safeguards storage on Amazon Bedrock. Whichever party holds them, the platform serving Claude or its end customer, creates them by following AWS's instructions with these settings:

- The Region is the one where the end customer's project will be created.
- `aws:SourceAccount` in both the bucket policy and the key policy is the platform's AWS account ID, not the end customer's.
- S3 event notifications cover `review-cases/` and `review-notices/`, so that no Safety Case goes unnoticed.